**Testing a document when sub-agents are unavailable**

Without sub-agents, as in the claude.ai web interface, the user is the one who puts a finished draft in front of a context-free reader. Claude generates 5-10 questions readers would realistically ask, and the user takes them to a new conversation at https://claude.ai. The document goes in by pasting or sharing it; a link works if it sits on a shared doc platform with connectors enabled. The fresh instance is Reader Claude, and this procedure is the manual form of Reader Testing in Anthropic's doc-coauthoring skill.